A paused session in Claude Managed Agents (beta) is waiting for approval of a tool call, and it waits indefinitely. An unattended session therefore needs a client that answers paused calls or interrupts the session. In a session with async tools, a call waiting for approval doesn't stop the agent's other work. Review each paused call before allowing it: a client that allows every call without showing it to a person is the same as `always_allow`, the policy that runs calls without approval.